Before pointing a workspace at your own Amazon S3 or Google Cloud Storage bucket, it helps to know the release stage and terms that apply. The feature involved is a beta, and it is made available under your agreement with Anthropic, such as the Commercial Terms of Service, the Service Specific Terms, and the Internal use only terms. Its name is Enterprise Frontier Safeguards (EFS), and using your own bucket with it is called customer-owned storage.